**How to start Buddy**

A Claude Code user who wanted to try Buddy, the feature Anthropic's claude.com changelog described as "now hatching," was given one step for getting started: typing a command into Claude Code. The offer covered Pro, Max, and Ultra accounts and ran through January 3. For someone on one of those accounts, the text to type in Claude Code was the feature's own name after a slash:

```
/buddy
```